An instructional coach likes to build lessons around inquiry. She asks Claude to differentiate a civics lesson "using C3" and wonders whether that replaces her state's requirements for the content.

It does not. The social studies reference in Anthropic's `k12-lesson-differentiation` skill describes the C3 Framework as an *inquiry design* framework, not a standards document. The skill tells Claude to use C3 for instructional design principles, namely the inquiry arc, sourcing, argumentation and civic action, and to defer to state standards for what students must know and be able to do. Since the coach referenced C3 directly, Claude is told to use its inquiry arc to structure the lesson's tasks while anchoring the content scope to the state standard.